**Q: I built the Long-Horizon Coding Agent Demo image on my x86_64 machine and the push went through with no errors, so the architecture must be fine, right?**

It isn't, and a clean push proves nothing here. The onboarding guide for Anthropic's archived riv2025-long-horizon-coding-agent-demo repository warns that an x86_64 image will appear to push fine and then silently fail to start in production. The container runtime, AWS Bedrock AgentCore, runs on AWS Graviton, so Docker images must be ARM64. The guide says to always build with the platform flag:

```bash
docker build --platform linux/arm64 -t <ECR_URI>:latest .
```

Here `<ECR_URI>` stands for your Amazon ECR repository address, which the README says comes from `make show-config`.